A science teacher assumes that slides, short videos and printable handouts each need their own program, and is puzzled that one AI design tool is used for slides, animations and printable pages alike.

The explanation lies in the idea behind Claude Design. Nate Parrott, the Anthropic product designer who built it, wrote on July 24, 2026 that he had stumbled onto the answer while trying to improve Claude's design output: "Claude is really good with HTML." HTML is usually thought of as the format for websites. Parrott sees it as a rich, interactive visual medium, and he argues that anything that can be made in a slide deck, a video file or a PDF can be made in a web page. He therefore prompted Claude to produce HTML and gave it a split-view interface, with the chat on the left and the output on the right.